Setup requests for a Slack group direct message have three outcomes in the Claude Tag API (beta; only Claude Enterprise organizations have access). If the group direct message isn't set up, so Claude Tag holds no settings record for it, the request returns `400`. If the request carries settings, it returns `400` as well. Only one combination succeeds: the group direct message is already set up and the request has no settings object, which returns `200` as a read would.